Every request from a podcast show-notes generator started failing with a 403 error the morning its developer pointed it at Claude Opus 5.6 through Claude Models on Google Cloud (Google managed). The identical requests had worked on Claude Opus 5.5.

The likely cause is data retention. Claude Opus 5.6 requires 30-day data retention unless the organization is eligible to use it with zero data retention (ZDR), and Claude Opus 5.5 has no such requirement. On Claude Models on Google Cloud (Google managed), a request that doesn't meet the requirement returns a 403 error until data sharing is turned on, so turning it on is the fix. On the Claude API, the same unmet requirement returns a 400 error instead.

Anyone who uses Legacy ZDR or a cloud platform should check whether retention needs to be turned on before switching to Claude Opus 5.6.